Over a year, a sewing-pattern marketplace revised the skill that teaches its Claude Managed Agents assistant how to convert garment sizes. The maintainer now considers tearing it down with Terraform and assumes that earlier revisions will remain as a fallback.

They won't. In the Anthropic Terraform provider, running `terraform destroy` on an `anthropic_skill` resource deletes the skill and all of its versions, not just the most recent one. This differs from an agent (`anthropic_beta_agent`), which destroy archives permanently rather than deletes. If she might want an older revision later, she should keep her own copy of its files before running the command.

Two conditions can stop the run. Some resources have deletion protection, on by default, which makes `terraform destroy` stop with an error. With a login on the Claude API, she needs at least a developer role for skills, even to read them.